# Test Plan: Thinking Behavior to Verify Before Changing Claude Models

An application that lets operators pick a Claude model should test how each choice treats thinking settings in the Claude API. Two terms recur in the plan. `budget_tokens` is a fixed thinking allowance, and effort (`output_config.effort`) sets how deeply a model thinks.

| Test | Model | Request | Expected result |
|---|---|---|---|
| 1 | Opus 4.6, Sonnet 4.6 | includes `budget_tokens` | deprecated; flag it for cleanup |
| 2 | Opus 4.7+, Sonnet 5+, Fable / Mythos 5/5.1/5.2 | includes `budget_tokens` | 400, because the field is removed |
| 3 | Claude Haiku 5.5 | includes `budget_tokens` | 400 |
| 4 | Claude Haiku 5.5 | no `thinking` | adaptive thinking, its only mode, is on |
| 5 | Claude Opus 5 | `{"type": "disabled"}`, effort `high` or lower | accepted |
| 6 | Claude Opus 5.5, Claude Opus 5.6 | `{"type": "disabled"}`, any effort | 400 |

Two further changes raise no error, so they need their own checks.

The first is default effort. A request that names no effort runs at `high` on Claude Opus 5 and at `medium` on Claude Opus 5.5 and Claude Opus 5.6. A test can assert that the request builder sends `output_config={"effort": "high"}` wherever the earlier level should be kept.

The second is thinking display. On Fable 5/5.1/5.2, Mythos 5/5.1/5.2, Opus 4.7+ and Sonnet 5+, display is omitted unless requested, so `block.thinking` is empty in the Python SDK. Any screen that shows reasoning should be tested with `thinking={"type": "adaptive", "display": "summarized"}`, which returns summarized thinking text.